Judgment and relationship context are what a written handoff memo can't pass from one clinic student to the next. For that reason the outgoing and incoming students should also have a conversation where feasible, with the memo standing as the record of the facts. The line "the memo captures facts; a conversation captures judgment and relationship context the memo can't" comes from the `/semester-handoff` skill in the legal-clinic plugin of Anthropic's claude-for-legal repository.